**Q: Most common place a Zoom App runs? And what can it do there?**

The most common surface is the meeting sidebar, whose running context value is `inMeeting`. A running context is the name of the Zoom client surface where an app is loaded, and the Zoom Apps SDK reference in the partner-built Zoom plugin (Anthropic's knowledge-work-plugins repository) calls `inMeeting` the primary one. The app appears as a sidebar panel during a meeting.

All meeting APIs are available in this context, along with sharing, invitations, breakout rooms and recording. An app detects it by comparing the `runningContext` property returned by `zoomSdk.config()` with the string `'inMeeting'`.